**What changes and what stays when single sign-on goes live**

Self-hosted Claude Managed Agents, available by request through an Anthropic account team, starts with one way in: a shared secret called the server API key. Single sign-on adds a second way, a token from your OpenID Connect (OIDC) identity provider, which a person or a service can present.

*Stays the same*

- The server API key continues to work, with access equal to the `admin` role. Automation that uses it still sees and changes everything.
- Resources made with the key earlier remain visible to the key and to administrators.

*Changes*

- A token caller gets `admin`, `developer`, or `user` according to the groups in the token. Where more than one mapping applies, the highest role is granted.
- A `developer` or `user` does not inherit the old shared view. Agents, sessions, and other resources created with the key before the switch are missing from their lists, and fetching one by ID produces the same answer as an ID that was never issued. Resources created by teammates behave likewise.
- Those two roles have no means of sharing a resource with another caller or with a group.

*Easy to misjudge*

- Granting `admin` so that someone can reach the older resources gives far more than visibility. An administrator can launch a session that uses any user's vault, so the role suits only groups trusted with the MCP tokens of every user.
- Granting `developer` in place of `user` reveals no extra resources. It matters when the server forwards session metadata to other services in request headers or agent tokens: a `developer` can set the forwarded keys freely, while a `user` gets a `403` error.